`not_found_error` is the error type that the Claude API sends with HTTP status 404. It covers more than a wrong URL. An unknown endpoint triggers it, and so does a model that is not found. It is also the response for a model that is not available to the caller's organization, so a 404 does not prove that the model ID is wrong. The error is not retryable.